**`rate_limit_id` and `workspace_id` in a WorkspaceRateLimit entry**

Two string identifiers appear on every WorkspaceRateLimit entry returned by the Claude API's List Workspace Rate Limits endpoint. `rate_limit_id` is the `id` of the organization's RateLimit entry that this workspace entry applies to. `workspace_id` is the ID of the Workspace that the entry applies to.

```json
{
  "rate_limit_id": "rate_limit_id",
  "type": "workspace_rate_limit",
  "workspace_id": "workspace_id"
}
```

The sample omits the entry's other fields.